A letter template saved as `template.txt` or `notification.txt` will not be picked up, because nothing in either name indicates a decision type. Names that do work range from short ones, such as `approval.txt` and `deny_letter.txt`, to longer ones that also mention the payer type, such as `medicare_approval_letter.txt`, `commercial_denial_template.txt` and `medicaid_pend_notification.txt`. These good and bad naming examples come from the template guide of the Prior Authorization Review skill, a Claude Code skill in anthropics/healthcare.